Doubt stalls AI adoption, while owners who feel confident enough to connect their tools get far more value, Lina Ochman said of Anthropic's product data in a September 10, 2026 article. Privacy, security and governance questions came first at each workshop of the Claude SMB Tour. Data security was also the adoption barrier named most often by 503 small business decision-makers, whom Anthropic surveyed before launching Claude for Small Business.